**Q: I want to copy each Claude Code conversation into an archive folder automatically when the session ends. How does my script find the right file?**

Read the `transcript_path` field. Claude Code passes it as input to hooks and to status line commands, and it holds the path to the session's transcript file. For your case, use a `SessionEnd` hook, which can archive the transcript when a session ends.

The transcript is a JSONL file with one JSON object per line. Its entry format is internal to Claude Code and changes between versions, so a script that parses those lines directly can break on any release. For structured answers from a session, use `claude -p --resume` with `--output-format json`.